Before she writes any application code, Ingrid, a freelance consultant, wants to check from her terminal that her client's onboarding instructions upload to Claude. She has an API key in the `ANTHROPIC_API_KEY` environment variable and curl installed.

One command against the Claude API's Create Skill endpoint (`POST /v1/skills`, in beta) does it:

```bash
curl https://api.anthropic.com/v1/skills \
    -H 'Content-Type: multipart/form-data' \
    -H 'anthropic-version: 2026-10-21' \
    -H "Authorization: Bearer $ANTHROPIC_API_KEY" \
    -F 'files[]=@/path/to/file'
```

The host is `api.anthropic.com`, the key goes in the `Authorization` header as a bearer token, and `-F` attaches a file under the `files[]` parameter. Ingrid replaces `/path/to/file` with her own path, keeping in mind that the upload must include a `SKILL.md` file at the root of a single top-level directory. A 200 response contains the new Skill's `id`.